A budget owner at a manufacturing company only thinks about Claude spending limits when someone complains about being blocked, so every change is a reaction. Meanwhile, a group that barely uses Claude has had a generous limit since launch. Claude Enterprise spend caps, the ceilings on consumption, should be reviewed on a cadence and in both directions. One direction is which members and groups are reaching their caps; the other is which are underutilizing them. Looking both ways lets him pre-empt increase requests and make adjustments that better balance spend across the organization. Monthly is the suggested starting cadence, using the analytics dashboard. He can tighten to weekly or biweekly while the picture is still forming, such as in the first months of a rollout, and stretch back out as changes plateau.